The signature of `client.Beta.Messages.NewToolRunnerStreaming`, the beta streaming tool runner constructor in the Claude API Go SDK, has two parameters. First comes the tool list, typed `[]anthropic.BetaTool`. Second comes an `anthropic.BetaToolRunnerParams` value, which holds the request in a field named `BetaMessageNewParams` and also accepts `MaxIterations`.

```go
runner := client.Beta.Messages.NewToolRunnerStreaming(tools, anthropic.BetaToolRunnerParams{
    BetaMessageNewParams: params,
    MaxIterations:        5,
})
```

In this call `params` is a `BetaMessageNewParams`, and 5 is an example value for `MaxIterations`.